A new sub-investigator notes that a participant had only a mild reaction after dosing but was admitted to hospital because of it. He assumes a mild event can't be one of the grave ones.

The clinical-trial-protocol skill in Anthropic's healthcare plugin (GitHub repository anthropics/healthcare) marks the distinction he is missing as important in protocol Section 8.3.3.1: "Severity (Grade) ≠ Seriousness (SAE)." Severity is the CTCAE v5.0 grade, from Grade 1 (mild) to Grade 5 (death). Seriousness is a separate question of whether the event meets any criterion for a serious adverse event (SAE), and new or prolonged hospitalization is one of those criteria. The skill's own example matches his case: a Grade 1 reaction requiring hospitalization is an SAE. He should record the event as Grade 1 and also mark it as serious.